To see how Anthropic's polling of an issuer's signing keys is going, retrieve that Claude API federation issuer or list the organization's issuers; both responses include the live polling state, even for archived issuers. Expect null in three typical cases: the issuer uses inline keys and is not polled, polling has yet to begin, or the status is unavailable for the moment. The field on the beta `BetaFederationIssuer` object is `poll_status`, of type `BetaFederationIssuerPollStatus`.